The SELECT BRIEF of `/math-proof:siege`, a skill in the math-proof Claude Code plugin, covers the case of a raised goal. In a siege run the judge sub-agent may raise the goal to a more significant statement once it is proved. If a goal was proved and the later, raised goal was not, the brief treats the proved goal as the draft's main claim. Concrete routes toward the raised goal may still be committed, meaning sent out as queries for a full rigorous proof.